Translating a TypeScript or PHP approval gate into C# line by line produces a gate that blocks nothing. In those two SDKs the Claude API's beta tool runner skips execution once the loop has answered every call through `pushMessages`. The C# counterpart, `runner.PushMessages(...)`, lets the function execute all the same. The working place for a refusal in C# is the tool's `Run` method: test for approval there and, when it is missing, return a "user declined" result.